# How to Open a Control Channel for Anthropic's Sandbox Runtime

The `--control-fd <fd>` option of Anthropic's Sandbox Runtime (`srt`, a beta research preview) lets a caller send config updates while the sandboxed command runs. `srt` reads them from a file descriptor that the caller has already opened.

**1. Choose a valid descriptor.** It must be a readable integer of 3 or above, since `0`-`2` are the standard streams. If `srt` cannot read it, `srt` exits with an error instead of running the command, so a dead channel never passes for a live one.

**2. Give `srt` a dedicated, read-only end.** `srt` switches a pipe or socket to non-blocking mode, and that flag lives on the open file description. Any other holder of the same description, such as a shell's `exec 3<fifo` or a `pass_fds` of a descriptor the parent goes on using, gets `EAGAIN` from its own blocking reads from then on.

**3. Start the command.**

```bash
# fd 3 is the read end of a pipe the caller writes lines to
srt --control-fd 3 -- npm test
```

**4. Write complete configs.** Send one JSON object per line, shaped like the settings file. Each line is validated against the same schema and replaces the whole config. `network` and `filesystem` are required, and an omitted key returns to its default.

**5. Keep the channel alive.** A channel that dies before delivering a single update takes the command down with it. One that dies afterward is reported, and the command continues under the config last applied.

The sandboxed command never receives this descriptor. On macOS and Linux, `srt` points that slot at `/dev/null` for the command, so nothing inside can read the updates or write a config of its own. On Windows, the command is spawned with the three standard streams alone.